Unsure how Claude would best use her tools, a developer of a school gradebook assistant marks all of them as usable both straight from the model and from scripts. She reasons that more freedom can't hurt.

The Claude API permits this setting, `["direct", "code_execution_20260120"]`, in the `allowed_callers` field. That field specifies which contexts can call a tool in programmatic tool calling, the feature where Claude's code calls tools inside a code execution container (version `code_execution_20260120` or later). The recommended practice, though, is to pick one value per tool, because a single value gives Claude clearer guidance on how best to use it.

For her app on `claude-sonnet-5-6`, she sorts the tools. `get_student_scores` returns many rows worth aggregating in code, so it gets `["code_execution_20260120"]`. `post_announcement` is a one-off action, so it gets `["direct"]`.